Putting `color` or `experimental` into a subagent definition passed on the Claude Code command line has no effect: neither is accepted there, and each is ignored instead of rejected. The frontmatter fields that do work in this JSON are `background`, `autoCompactWindow`, `description`, `disallowedTools`, `effort`, `hooks`, `initialPrompt`, `isolation`, `maxTurns`, `mcpServers`, `memory`, `model`, `omitClaudeMd`, `permissionMode`, `skills`, and `tools`. These rules cover definitions supplied through the `--agents` flag.